**Worked Example: A Prospect Summary With Missing Information**

The prospect-intake skill in Anthropic's Claude for Financial Advisors plugin includes a prospect summary template with a rule for information that the supplied file lacks. This hypothetical case shows the rule applied.

Suppose a prospect hands over files for two accounts. The first is a Traditional IRA whose statement shows the fund names and the account value, but neither the custodian nor the statement date. The second account's file shows its custodian, statement date and tickers, but its value can't be read.

The Accounts in Scope table gives each account a row for its type, its custodian or provider, and its statement date. The IRA's row carries the template's marker in two cells:

```markdown
| Account Type | Custodian/Provider | Statement Date |
|---|---|---|
| Traditional IRA | — not shown on file provided | — not shown on file provided |
```

The Holdings Snapshot table, which lists the tickers or fund names in each account, can be filled in for both accounts. Had either file omitted the holdings, that cell would take the same marker.

The total is different. Although the IRA's value is known, the template calls for the marker whenever any account's value couldn't be read, so the line reads:

```markdown
**Total across all accounts:** — not shown on file provided
```

At the bottom, the template's closing note stays in place. It says that the summary confirms what was received and reviewed, and that it is not an investment proposal, allocation recommendation, fee quote or performance projection. Those items come separately once the full proposal is built.